Anthropic's eligibility list for Enterprise Frontier Safeguards (EFS) can be skipped when three conditions all hold. Anthropic has approved the platform's eligibility criteria in writing. The customer satisfies those criteria. The customer also has a direct agreement with the platform. With all three in place, the platform that serves Claude to this customer marks them as eligible for EFS without using the list.